A C# console program that labels Claude's reasoning and answer differently has to know which variant each response block holds. Walking `response.Content` in order, it meets the thinking blocks first and the text block after them. An `if`/`else if` pair can test each `ContentBlock` union and receive the typed object at once. The Anthropic C# SDK provides this test as its `TryPick*` methods.

```csharp
foreach (var block in response.Content)
{
    if (block.TryPickThinking(out ThinkingBlock? t))
    {
        Console.WriteLine($"Reasoning: {t.Thinking}");
    }
    else if (block.TryPickText(out TextBlock? text))
    {
        Console.WriteLine($"Answer: {text.Text}");
    }
}
```